`@builtin` is the origin suffix for plugins that are built into Claude Code. In a plugin id of the form `<name>@<origin>`, it tells you that the plugin is part of the product and did not come from a marketplace, a skills directory, or your claude.ai account. You enable or disable these plugins in `/plugin`. Some of them can't be turned off, and the built-in guard is one example.